**Bundler or CDN: how it affects MCP App tool registration**

Browsers can't resolve package names such as `@modelcontextprotocol/ext-apps` and `zod`, and that shapes how an MCP App view gives Claude its app tools (actions that change the open UI). A view whose script goes through a bundler can import both packages by name and register tools with `app.registerTool`. When the view gets the MCP Apps SDK from a CDN, the method to use is handler registration with hand-written JSON Schema, through `onlisttools` and `oncalltool`.